# What the Claude Code Action solutions guide contains

Claude Code Action is a general-purpose Claude Code action for GitHub pull requests (PRs) and issues that can answer questions and implement code changes. Its repository, anthropics/claude-code-action, includes a guide at `docs/solutions.md` titled "Solutions & Use Cases". The guide collects ready-to-use solutions for common automation scenarios, and each one comes with working examples, configuration details and the outcome to expect.

Eight scenarios appear in the guide's table of contents. Five of them concern pull request review: automatic PR code review, reviewing only specific file paths, reviewing PRs from external contributors, a custom PR review checklist, and security-focused PR reviews. The other three are scheduled repository maintenance, issue auto-triage and labeling, and documentation sync on API changes.

The first solution, automatic PR code review, is meant for reviewing every pull request that is opened or updated in a repository. It carries one condition: the action skips pull requests from forks unless `allow_fork_prs` is `true`.

The second solution narrows the trigger. To run the action only when specific critical files change, the workflow places a `paths:` filter under the `pull_request` trigger. The guide's example looks like this:

```yaml
on:
  pull_request:
    types: [opened, synchronize]
    paths:
      - "src/auth/**"
      - "src/api/**"
      - "config/security.yml"
```

Those three entries are sample paths. The guide describes this filtered pattern as useful for compliance or security reviews.